**Q: A colleague told me the Bright Data plugin's structured extraction is really just for Amazon product pages. Is that so?**

No, the coverage is wider than Amazon. The Claude marketplace listing for the Bright Data plugin says it lets a Claude Code agent extract structured data from 40+ major websites. The sites it names are Amazon, LinkedIn, Instagram, TikTok, YouTube, Facebook and Reddit, followed by "and more". Amazon does appear in one suggested prompt, "Get the product details from this Amazon URL", but another example targets a social platform: "Extract the Instagram profile data for @natgeo". Both prompts pull structured data from supported platforms.